**Q: My script creates user profiles against the Claude API. We're moving to Claude Platform on AWS and want the profiles in our organization there. What changes?**

Two things in the call and one in your expectations. Point the script at the Claude Platform on AWS base URL and authenticate the way that platform requires. Then make sure the principal making the calls has been granted the user profile IAM actions.

As for expectations: the enforcement fields on user profiles held on Claude Platform on AWS don't always report restrictions and bans. A profile whose fields show nothing may still have one, so don't treat those fields as a complete record of an end customer's status.